A product researcher has weeks of customer calls on Zoom. She wants to find the ones where pricing came up, pull whatever was attached to them, get at the recordings, and turn her written notes into a shareable document. She wonders whether Zoom's MCP connection can handle this.

According to the zoom-mcp skill in the Zoom plugin, a Claude plugin in Anthropic's knowledge-work-plugins repository, Zoom MCP is good for four things, and each matches one of her tasks:

- semantic search across meetings, for finding the pricing calls
- retrieval of meeting-linked assets, for the material tied to each call
- recording-resource retrieval, for the recordings
- Zoom Docs creation from Markdown, for her notes

Her work stays within Zoom MCP. If she later needed to create, update, deterministically list or delete a meeting, the skill would point her to the Zoom REST API instead.